An engineering manager, Rafael, hears a colleague describe previewing apps and merging changes from inside a coding assistant. He asks whether his team has to wait for access and what they must do to get it.

The features belong to Claude Code on desktop, and Anthropic made them available to all users when it announced them on February 20, 2026. The release covered previewing a running app, code review of local diffs through the "Review code" button, monitoring of GitHub pull requests with optional auto-fix and auto-merge, and moving sessions from the command line to the desktop app and from the desktop app to the web or mobile. To get started, members of Rafael's team who already have Claude Code on desktop update it, and those who don't download it. Anthropic pointed to the documentation for further detail.